Emergency data in Zoom Phone is read through APIs such as List emergency addresses, List emergency service locations, List default emergency address users and List nomadic emergency services users. Location data is read through List tracked locations, List real time location for users, List real time location for IP phones, List detectable personal location users and List users permission for location sharing. Both groups fall under the OAuth permission `phone:read:admin` in the Classic OAuth Scopes reference of the partner-built Zoom plugin (anthropics/knowledge-work-plugins).